Claude Desktop v19.9903.1 (2026-12-10) bundled Claude Code 2.1.345 and made that the version SSH hosts needed. Three groups of administrators had to act: those who install Claude Code on SSH hosts themselves, those who serve it from their own mirror, and those who start their own copy through a launcher. They had to add 2.1.345 before computers updated. Otherwise, the updated computers might not reach SSH sessions on those hosts.